`/litigation-legal:subpoena-triage` is the command that the litigation-legal plugin, in Anthropic's GitHub repository anthropics/claude-for-legal, uses for a subpoena served on the company. Its form is:

```
/litigation-legal:subpoena-triage [path]
```

It has two outputs. One is `triage.md`, an analysis of scope, merit, options and recommendation. The other is an objections memo. Both are drafts for an attorney to review and verify.